**Do advisor consultations eat into my executor's task budget or inherit its service tier?**

*Experienced with the Messages API, new to the advisor tool. I assumed whatever I arranged for the main model applies to the whole request.*

Neither arrangement carries over. In the advisor tool (beta), the executor is the model running your task and the advisor is a second model that it consults in a separate sub-inference.

A task budget applied to the executor is not drawn down by advisor tokens.

Priority Tier is applied to each model independently. A commitment on the executor model, say Claude Haiku 5.5, does not extend to calls made to a Claude Opus 5.6 advisor. Those calls run at Priority Tier only if your organization also holds a commitment on the advisor model.